Data and query work accounts for several tools in a 24-tool plugin in the Claude marketplace. Datasets appear in the names `abacum_get_datasets` and `abacum_describe_dataset`, and tables in `abacum_list_tables` and `abacum_unload_tables`. The group also has `abacum_execute_sql`, `abacum_search` and `abacum_describe_data`. All 24 names share the `abacum_` prefix, because they belong to the Abacum plugin for Claude.